**We use Okta. Besides the MCP entry itself, what has to be in place for `enterpriseManaged` to work in Claude Desktop on 3P?**

`oauth.enterpriseManaged` on a `managedMcpServers` entry has your identity provider confirm each person to the MCP server, and it depends on how people sign in to the app. The app sign-in must be one of two kinds:

- It can be `inferenceIdpOidc` with `bearerTokenType` set to `access_token`.
- It can be `bootstrapOidc` with a `clientId` whose ID tokens your gateway never gets.

The `scopes` of that sign-in need `openid`, `profile`, `email` and `offline_access`.

At the identity provider, allow that client to connect to the service. In Okta, you make it an AI agent with `Client ID only`. The MCP entry still needs `clientId`, one `authorizationServer` and an API `scope` from the connector's service.